**Q: I'd like to contribute to MCP and understand how the project is run. Is governance written down in proposals too?**

It is. These Model Context Protocol (MCP) Specification Enhancement Proposals (SEPs) on governance and the SEP process all have status Final:

| SEP | Subject | Created |
| - | - | - |
| SEP-932 | MCP governance | 2025-07-08 |
| SEP-994 | Shared communication practices | 2025-07-17 |
| SEP-1302 | Working groups and interest groups | 2025-08-05 |
| SEP-1850 | PR-based SEP workflow | 2025-11-20 |
| SEP-2085 | Governance succession and amendment procedures | 2025-12-05 |
| SEP-2148 | Contributor ladder | 2026-01-15 |
| SEP-2149 | Group governance and charter template | 2025-01-15 |
| SEP-2484 | Conformance tests required for Standards Track SEPs to reach Final | 2026-03-27 |

SEP-1302 is typed Standards Track, while the other seven are Process proposals.